**Self-check: five exercises on Security posture activities in the Compliance API**

These exercises concern `org_security_control_attestation_updated`, the Activity Feed type for changes to attestations on the Security posture page.

**1.** The Compliance API is enabled, and your Compliance Access Key covers the organization with only the `read:org_audit` scope. Can it read these activities?
*Answer:* Yes. That scope works, and so does `read:compliance_activities`. One of the two is required, along with coverage of the organization and an enabled API.

**2.** A colleague attests an information-only control as Reviewed. Which `status` string appears?
*Answer:* `completed`. Reviewed is recorded under that value.

**3.** An activity has `"control": "oauth_conditional_access"`. Which field tells you whether this control is automatic, manual, or information-only?
*Answer:* None does. The `control` string only identifies the control. Handle it as opaque, and pass along identifiers that are not documented.

**4.** Two activities share one `created_at`. One has a `user_actor` and the other a `system_actor`. Did both changes happen at that moment?
*Answer:* Not necessarily. The `user_actor` entry, which names the person through fields such as `email_address` and `user_id`, is stamped with the time of the person's change. The `system_actor` entry is automatic, for example `lapsed`, and is stamped with the time of recording, which can come after the change.

**5.** What did this excerpt record?

```json
{
  "created_at": "2026-10-22T09:30:00.000000Z",
  "action": "changed",
  "status": "completed",
  "previous_status": "completed"
}
```

*Answer:* A save that kept the value. On or before October 23, 2026 (UTC), such a save could be logged as `changed`. The date falls on or before that day and the two status fields match, which together identify the case.